The `system` parameter of `client.messages.create` sets the system prompt in the Claude API TypeScript SDK. It sits at the top level of the request, beside `model` and `messages`. The value can be a plain string, as below, or an array of text blocks such as `[{ type: "text", text: STABLE_SYSTEM, cache_control: { type: "ephemeral" } }]`, where `STABLE_SYSTEM` is a string holding the prompt.

```typescript
const response = await client.messages.create({
  model: "claude-opus-5-6",
  max_tokens: 16000,
  system: "You are a helpful coding assistant.",
  messages: [{ role: "user", content: "How do I read a JSON file?" }],
});
```